Claude Tag, Claude working in a team's Slack, stops reading a channel when a lot of messages have piled up there since it last posted. Its unprompted replies, the ones it sends without being mentioned, stop at the same time. Claude Tag makes no announcement when this happens. Mentioning Claude in the channel starts it reading again.